**Most steps my Claude agent takes are pretty routine, but every now and then it hits a really tricky judgment call. It feels wasteful to pay top-model prices for the entire run. Is there a known setup where it asks for help only at those moments?**

Yes, that matches the executor-advisor pattern, one of the two common multimodel patterns on Claude Platform. The executor is the model carrying out the task, and when it reaches a hard decision, it escalates that decision to a second model, the advisor.

Like other multimodel strategies, it pairs a lower-cost model with a frontier model so that most tokens are billed at the lower rate. In your case, the routine steps stay with the executor and the tricky judgment calls go to the advisor. Implementation options appear in Anthropic's guide "Optimizing for cost and intelligence."